**Spend caps in the Claude apps gateway don't expire**

A cap that an admin creates through the Claude apps gateway's admin API stays in place however much time passes, and the same is true of a group's pooled budget (available with v2.1.316 or later on each replica). Spend counters, audit entries and identity rows age out on retention windows, but configured limits are removed only by an API delete, such as this call for a cap:

```
DELETE /v1/organizations/spend_limits/{id}
```

The table that holds caps and pooled budgets is `spend_limits`.